**What to confirm before expecting captions**

Two conditions, one at the account level and one at the session level, should be confirmed before a Windows application tries to produce real-time captions with the Zoom Video SDK. The Zoom account has to be valid and include the transcription feature, and the session has to have live transcription enabled. Both appear as prerequisites in the "Live Transcription" example of the partner-built Zoom plugin in Anthropic's knowledge-work-plugins repository.